Success and failure both have to reach the agent. A custom tool call in Claude Managed Agents (beta) doesn't close until a result arrives, so a deploy that crashes without reporting leaves its call open. Python clients avoid this by catching the exception and turning it into text plus an error flag:

```python
def run_deploy(tool_input: dict[str, object]) -> str:
    if "branch" not in tool_input:
        raise ValueError("branch is required")
    return "Deployed to staging."


tool_input: dict[str, object] = {}
try:
    text, is_error = run_deploy(tool_input), False
except Exception as error:
    text, is_error = f"Deploy failed: {error}", True
```

The client then sends both values in a `user.custom_tool_result` event through `client.beta.sessions.events.send`.